Eager input streaming is switched on per tool, by setting `eager_input_streaming: true`, and it should be set when streaming tool use on the Claude API. With it, tool input streams as it is generated. Without it, the API buffers each tool-input parameter, and the `input_json_delta` content that carries the input lands in one burst at the end. The TypeScript example uses the beta `betaZodTool` option form of `@anthropic-ai/sdk` 0.136.0 and later.

```typescript
import { betaZodTool } from "@anthropic-ai/sdk/helpers/beta/zod";
import { z } from "zod";

const getWeather = betaZodTool({
  name: "get_weather",
  description: "Get current weather for a location",
  inputSchema: z.object({ location: z.string() }),
  run: async ({ location }) => `72°F and sunny in ${location}`,
  eager_input_streaming: true,
});
```